A schema can declare that a `location` value is a string without showing whether it looks like "Tokyo, Japan" or "San Francisco, CA". Sample calls fill that gap by demonstrating formats, the use of optional parameters, and the layout of complex inputs. The Claude API puts such samples into the prompt next to the tool schema, giving Claude concrete models of well-formed calls. A developer supplies them through the optional `input_examples` array on the tool definition.